`client.beta.agents.create` is the Python SDK call, in the beta namespace, that creates a Claude Managed Agent. The Claude Cookbook fraud-review recipe for MongoDB Atlas passes it a name, a model, a system prompt and a list of custom tool definitions:

```python
agent = client.beta.agents.create(
    name="MongoDB Atlas fraud reviewer",
    metadata={"anthropic_cookbook": "claude-cookbooks/cma-with-mongodb-atlas"},
    model=MODEL,
    system=SYSTEM,
    tools=TOOLS,
)
```

`MODEL`, `SYSTEM` and `TOOLS` are variables defined in the notebook. The `metadata` argument only tells Anthropic which cookbook the agent came from, and it is safe to remove.